For a plant-care advice app, a developer has a self-hosted Claude Managed Agents Compose stack (development only) and needs a starter agent that uses tools without pausing for her approval each time.

A Markdown file and one `ant` CLI command do this. She saves `quickstart-agent.md`:

```markdown
---
name: Quickstart agent
model: claude-opus-5-6
tools:
  - type: agent_toolset_20260401
---

You are a helpful assistant.
```

In the terminal where `ANTHROPIC_BASE_URL` and `ANTHROPIC_API_KEY` point `ant` at her server, she runs:

```bash
ant apply --yes quickstart-agent.md
```

The frontmatter names the agent, selects `claude-opus-5-6`, and lists `agent_toolset_20260401`. With this file the agent has the built-in tools and runs them without asking her first. Those tools run in containers on the Docker host, so she uses a machine that holds nothing she needs to protect.